**Q: Which Claude models support fallback credit?**

Fallback credit, the beta Messages API feature (`fallback-credit-2026-07-01`) in which a refusal returns a token that lowers the cost of retrying on another model, lists ten supported models. Grouped by family, they are:

- **Fable:** `claude-fable-5-2`, `claude-fable-5-1`, `claude-fable-5`
- **Mythos:** `claude-mythos-5-2`, `claude-mythos-5-1`
- **Opus:** `claude-opus-5-6`, `claude-opus-5-5`, `claude-opus-5`
- **Sonnet:** `claude-sonnet-5-6`, `claude-sonnet-5-5`

The retry itself has to go to a permitted fallback model within 5 minutes. For example, a request refused by `claude-opus-5-5` can be retried on `claude-opus-4-8`, passing the token from `stop_details.fallback_credit_token` and sending the beta on both calls.